Month end is approaching, and a fund controller has been told that an AI agent may soon take on part of the close. She wants some way to tell later whether it did better or worse than her staff. Anthropic's guide "The AI investment firm" describes a practice at leading firms called "record baselines." Before an agent takes on a core process, the firm records two things about the people doing the work today: how long it takes them and how often they get it right. The guide gives example measures such as days to close the books, or hours to get from an earnings print to a position. Timing matters, since the recording happens before the agent starts. The controller would therefore log her team's days to close and their accuracy now.